Pyvar Alm is a plugin listed on the Claude marketplace at claude.com. It includes a single skill, named `pyvar-alm`. According to the listing, that skill runs pyvar's 33 ALM and balance-sheet functions, where ALM stands for asset-liability management, and it runs them on the live pyvar.com API. The plugin's marketplace page carries an "Add to Claude" link and opens its summary with the count "33 functions".